Digital signage in an airport lounge runs on small Linux boxes. A technician wants Claude to read the player software's release page and inspect a box, and has started writing a schema and a download function for the web part.

The Claude API already offers web fetch as a server tool, which Anthropic runs. It is declared with a versioned `type` and a `name`. A user-defined client tool, which the technician's code runs, takes `name`, `description` and `input_schema`. One `tools` array, here in Python, holds both:

```python
tools = [
    {"type": "web_fetch_20250910", "name": "web_fetch", "max_uses": 5},
    {
        "name": "run_command",
        "description": "Run a shell command on this computer and return its output.",
        "input_schema": {
            "type": "object",
            "properties": {
                "command": {"type": "string", "description": "The command to run"}
            },
            "required": ["command"],
        },
    },
]
```

If Claude calls both together, the fetch waits until the `run_command` result is returned.